Over time, Carlos has written a lot of plumbing around his C# media-cataloguing tool: code that glues streamed chunks together, a separate HTTP call for sending files, and a wrapper that intercepts every request to Claude. He wants to know which parts the library can now take over.

The Anthropic C# SDK client added the matching pieces across three releases. Version 12.1.0 (2026-01-06) added `EnvironmentUrl` and multipart form data support. Version 12.5.0 (2026-02-12) added streaming aggregators and enabled the upload endpoint. Version 12.25.0 (2026-06-05) added first class handler support. Streaming aggregators correspond to his chunk-joining code, the upload endpoint to his separate file call, and handler support to his wrapper. The first two need 12.5.0, and Carlos moves to 12.25.0 or later to get all of them.